**`/context` at the terminal in Claude Code 2.1.319**

`/context` at the terminal was improved in Claude Code 2.1.319 so that the table Claude reads stays short. Each list keeps its 10 largest rows. MCP tools that load on demand share one row per server until they're called.